The terminal at a vineyard-tour booking company shows a few lines of output after a developer runs the cosign check on a release of the MCP tunnel for Claude Enterprise. The team wants to host the release in its own registry and needs to know whether to go ahead.

The check covers three artifacts by digest: the Helm chart, the `tunnel-gateway` image and the `tunnel-client` image. For each one whose signature and provenance both pass, it prints a line starting with `Verified`. The number of those lines decides what happens next.

With three, the developer deploys by those same digests, and this is the point at which to copy the release into a private registry if the team uses one. With two, one or none, the release must not be deployed, and the next job is finding the fix for the failed verification.